**My gateway tidies up Claude API responses before returning them. Some thinking blocks have no text at all, and there's an `input_transformations` array I don't use. Can I drop both?**

Return both to the caller. A thinking block with empty text is complete, because its `signature` holds the reasoning in encrypted form. On Claude models with preserved thinking, callers are meant to send back the whole `content` array of each response, in order, with those empty-text blocks included. They can't do that if your gateway filtered the blocks out.

The `input_transformations` array should reach the caller too, even when your own code never reads it. Libraries and proxies in front of the Claude API have the same duty as gateways here.